**Q: New to this. When people say the Claude API "compacts" a conversation, what happens to it?**

Compaction takes a conversation that is nearing the context window limit, summarizes its contents, and reinitiates the conversation with that summary. The goal is a high-fidelity distillation, so the agent carries on with minimal performance degradation. The summary holds on to architectural decisions, unresolved questions and key facts, and it throws away redundant content. Keep in mind that compaction is lossy by design: the agent continues from a summary, and an overly aggressive one can drop details that matter later. On the Claude API, server-side compaction is `compact_20260112`, enabled with the beta header `compact-2026-01-12` as of March 2026.